# Worked example: repairing a draft payment demand

Suppose counsel is preparing a payment demand with the demand-draft skill from the claude-for-legal litigation-legal plugin. An earlier letter exists in the matter, and four passages need attention under the skill's rules.

**A remembered email.** Counsel recalls what the counterparty wrote but does not have the text. The skill tells Claude never to put quotation marks around words attributed to the counterparty, their counsel, a witness or any document without the exact passage. The line becomes a paraphrase with a placeholder: "Your [date] email stated X `[verify exact quote — email cite pending]`." Each `[verify exact quote]` must be flagged in the reviewer note before the letter leaves.

**A contract cite.** The draft says, "Section 4.2 requires payment within 30 days upon invoice receipt." A pinpoint cite (a citation to a specific section) must support the whole proposition: obligation, trigger and window. If Section 4.2 covers only the obligation, the cite is split, as in "Section 4.2 (payment obligation); Section 4.3 (30-day window)", or the proposition is narrowed.

**A stretched damages theory.** Claude is to flag the weakness for the sender under `[review — strategic call]` and present three options. The sender can press the theory with an alternative framing, drop it and rely on a stronger claim, or keep it as a hook with hedged language.

**A sentence lifted from the earlier letter.** The skill calls for echoing key terms, such as the characterization of the breach, the framing of the core obligation and the name of the transaction, without copying whole sentences. The passage is rewritten so that the new letter adds new facts, a new deadline or a new consequence.